The Claude Messages API error `each tool_use must have a single result` (400) arises when two results for one tool call have no response from Claude between them. For an async call whose older result is a progress update, meaning a running result after the first one, replace both results with one block. That block has the output of both and the `status` of the newer result. If the older result is final, drop the newer one, because a call accepts nothing after its final result.